Files API support on Claude Platform lets an application hand over a file a single time and reuse it afterward. The upload produces an identifier, and each later Messages API request places that identifier in a content block as `file_id`, so the file itself doesn't have to be uploaded again. Two platforms are excluded: the Files API is available on neither Amazon Bedrock nor Google Vertex AI, so code that reaches Claude through either of them can't use it.